Sometimes a Claude Fable 5.2 service has to keep answering while engineers track down code that edits earlier turns. The API can discard the invalidated thinking blocks and proceed without that reasoning, as long as the `thinking-binding-controls-2026-08-01` beta header is sent. This is a stopgap, since output tokens can go up. If a mismatch in production could only be your own bug, the default 400 error is the right behavior. The choice is made with `prefix_mismatch_behavior`, set to `"drop_block"` or left at `"error"`.